**Claude Code Q&A: MCP improvements across the 1.0 releases**

*I maintain an MCP server and I'm curious how Claude Code's handling of servers filled out during the 1.0 series. What landed when?*

Several releases each added something. Version 1.0.18 brought a detailed display of a server's tools to the `/mcp` command, along with auto-reconnection for MCP SSE connections when they disconnect. In 1.0.44, `resource_link` tool results became supported, and tool annotations and tool titles started to display in the `/mcp` view. Next, 1.0.48 added support for expanding variables in MCP server configuration. Support for MCP server instructions followed in 1.0.52.